**Web Fetch off or previews restricted right after launch**

If Web Fetch is off just after Claude Desktop starts on a device configured by a bootstrap server (a hosted endpoint returning each user's settings), the device may have recorded that the organization's own MCP server handles Web Fetch. That state lasts until a response is applied, and it doesn't occur when `managedMcpServers` is set in the device's own configuration. Previews in Code sessions can similarly see an empty host list during that period, because the device recorded that the last response limited hosts. The key involved there is `allowedEgressHosts`, and setting it on the device avoids the empty list.